Persistent `503` responses on Bundle writes can point to where an organization keeps its data. In the Claude Tag API (beta, Claude Enterprise organizations only), an organization that stores data outside the US receives a `503` every time it adds a repository or plugin to a Bundle. Adding or updating a credential or a domain entry returns the same status. When the error doesn't clear, stop retrying and ask your Anthropic account team whether your organization stores its data outside the US.